**Q: Quick check: the Marketing plugin's `/seo-audit` sorts keywords into four intent categories, correct?**

Correct. During its keyword research step, the `/seo-audit` skill in the Marketing plugin of Anthropic's anthropics/knowledge-work-plugins repository classifies search intent into four types: informational, navigational, commercial or transactional.

This intent classification is one of the things the skill tells Claude to assess for each keyword opportunity. It sits alongside search volume signals (high, medium, low), keyword difficulty (easy, moderate, hard), long-tail opportunities and question-based keywords.